**Incident review: rejected requests after a history-trimming change (Claude Fable 5.2, Messages API)**

*What happened.* A support-ticket agent moved to Claude Fable 5.2. Its harness, the code that assembles each request and runs the tools, shortened old tool results in place before every call to keep requests small. Partway through conversations, the Messages API began rejecting requests.

*Cause.* Claude Fable 5.2 uses preserved thinking. Altering an earlier message, the tool list, or the system prompt between requests makes every thinking block after the altered point invalid. Rejecting such a request is the default behavior of the Messages API. The Message Batches API handles the same situation by dropping the invalid blocks.

*Option considered.* The Messages API can be told to drop the blocks as well, by setting `thinking.block_binding.prefix_mismatch_behavior` to `"drop_block"`. The setting is in beta and needs the `thinking-binding-controls-2026-08-01` header. It has a cost: when Anthropic tested dropping earlier thinking on every turn, Claude Fable 5.2 redid its thinking and produced more output tokens. That result is the worst case, and the real increase follows how often a harness rewrites earlier turns. This harness rewrote history on each call, so the team declined to rely on the setting without first measuring output tokens on its own tickets.

*Fix.* The in-place trimming was deleted. Two methods shorten a history without causing the rejection: context editing, and compaction that keeps no earlier turns after the summary. The team adopted context editing. Outside those two methods, the harness now only appends. An append-only history loses no thinking and keeps the cache hit rate high.